A 400 from the Admin API's beta sign-out call for Claude Enterprise members (`POST /v1/organizations/users/{user_id}/sign_out`) can come from the request's form. Check that the ID in the path begins with `user_` and that the header `anthropic-beta: admin-user-sign-out-2026-10-08` is present. If the beta value is missing, the error message tells you what it should be. A different cause is that your organization doesn't have access to the endpoint, and that 400 carries the code `organization_not_enrolled_in_beta`.